**Turning off or relabeling an Anthropic API key from a script**

An API key that should stop being used can be deactivated by setting its status to `"inactive"`. A key with an unhelpful label can be given a new name. The Claude Admin API covers both jobs with a single update method, shown here in the Python SDK (releases since August 26, 2026):

```python
client.beta.organization.api_keys.update(
    "apikey_...",
    status="inactive",    # deactivates the key
    name="New Key Name",  # renames it
)
```

The key is identified by its `apikey_...` ID, and the method is `client.beta.organization.api_keys.update`.